**Finding a `claude-1.x` string in a configuration file**

During a cleanup, a team might find a model setting for the Claude API that reads `claude-1.2`. That value points to a model that cannot be used anymore, because it belongs to the Claude 1 family, retired on November 6, 2024. The same holds for `claude-1.0`, `claude-1.1` and `claude-1.3`. Whichever of the four appears, the model ID that Anthropic recommends putting in its place is `claude-haiku-4-5-20251001`. Testing the application with the new model helps measure how it performs on the team's tasks.